`com.anthropic:anthropic-java-google-cloud` and `Anthropic.GoogleCloud` are the Java and C# packages for Claude Models on Google Cloud (Anthropic managed); both clients are in beta. The Java artifact accompanies `com.anthropic:anthropic-java`, with both at the same latest version, and `GoogleCloudBackend` comes from `com.anthropic.googlecloud.backends`:

```java
AnthropicOkHttpClient.builder().backend(GoogleCloudBackend.fromEnv()).build()
```

C# takes one command, `dotnet add package Anthropic.GoogleCloud`, followed by:

```csharp
using Anthropic.GoogleCloud;

var client = new AnthropicGoogleCloudClient();
```